**The part number that isn't in the prompt**

Technicians at an elevator repair firm ask a helper bot which replacement board fits a given installation. The answer lives in the firm's private service records, which the bot never receives. The developer hopes that letting `claude-opus-5-6` reason longer on the Claude API will close the gap.

It won't. Thinking, the work Claude does before it answers, adds no facts that Claude lacks. Raising effort, which affects how often and how deeply Claude thinks, leaves the service records just as absent as before.

The fix is to get the relevant record in front of Claude with the question. Thinking helps most when an answer depends on steps, such as math, coding, analysis, and agent work. With the record supplied, it can help compare specifications across several boards, which is an analysis task.